A front-end developer at an online furniture shop adds code that talks to the Zoom Virtual Agent on the help page, and the browser console reports that the object he is calling doesn't exist. Specifically, `window.zoomCampaignSdk` is undefined.

The Virtual Agent troubleshooting guide in the Zoom plugin, part of Anthropic's knowledge-work-plugins repository, files this symptom under "SDK Not Ready". His code is reaching for the SDK before it is ready to be used.

The guide's fix has two parts. First, he should register his logic only after the `zoomCampaignSdk:ready` event has fired. Second, he should prefer `waitForReady()` when that method is available. In practice, he moves every call that touches `window.zoomCampaignSdk` so that it waits on `waitForReady()` where that exists, and otherwise runs only once `zoomCampaignSdk:ready` has arrived.